A hostname shaped like `abc123.tunnel.anthropic.com` is the **Domain** of a Claude Enterprise MCP tunnel, and its companion value with the `tnl_` prefix is the **Tunnel ID**. An Owner copies both after making the tunnel in claude.ai. The name typed at creation is permanent, with no rename afterward. The action that starts all this is **Create tunnel**, located under **Organization settings > Tunnels**.